One overlong turn is enough to end an agent's entire attempt, which explains how 85% of Claude Fable 5.2's attempts were cut off at 16,384 tokens although only 1.7% of its turns exceeded that length when given more room. On Anthropic's internal repository tasks at default effort, that cap left 20.3% solved at $27.96 USD each (list prices). With 64,000 tokens, cutoffs fell to 2%, and 77.4% were solved at $24.42 USD; with 128,000, there were no cutoffs, and 78.2% were solved at $24.52 USD. The setting varied was the Claude API's `max_tokens`.